# Review: an onboarding snippet for Claude Code agent view

A teammate proposed these steps for agent view, the research-preview screen that manages Claude Code background sessions. The team has a subagent named `reviewer` whose frontmatter sets `model`, and the author wants it to run on that model.

Shell:

```bash
claude agents --model opus
```

Dispatch input:

```text
/effort ultracode
/model sonnet
@reviewer check the auth changes
```

**Comment 1: `/effort ultracode` isn't accepted here.** The dispatch input takes `low`, `medium`, `high`, `xhigh`, or `max`, for example `/effort high`. Sessions in ultracode require opening agent view with `claude agents --effort ultracode`.

**Comment 2: `/model sonnet` hides the subagent's model.** Mentioning `@reviewer`, or starting the prompt with `reviewer`, is a valid way to dispatch it. While a `/model` choice in the dispatch input applies, though, the subagent's `model` isn't used. Drop the line, or enter `/model default` before dispatching.

**Comment 3: the launch flag has the same effect.** After `claude agents --model`, the subagent's `model` is ignored too. Launch without `--model`.

**Comment 4: explain the syntax.** `/model`, `/effort`, and `/fast` each take a value after the command, or show a list when typed alone. The value `default` undoes a choice, as in `/effort default`. `/effort`, `/fast`, and `/model` with nothing after it require Claude Code v2.1.299 or later.

Revised shell command:

```bash
claude agents --effort ultracode
```

Revised dispatch input:

```text
@reviewer check the auth changes
```